**Q: Can I force Code in Claude Desktop to be remote-only? We want everyone working on our SSH servers.**

Yes, in third-party deployments. Claude Desktop v4.23118.0 (2026-11-05) added `disableDesktopLocalSessions`, which turns off Code sessions that run on the device. WSL sessions are included in what it turns off. With the setting in place, Code offers only remote environments such as SSH. Set `sshHostAllowlist`, the allowlist of SSH hosts, along with it. If you also want to offer ready-made SSH connections in Code's environment menu, the same release added `sshConfigs` (beta), whose connections are checked against that allowlist.